**Approval requests on a thread's card**

A thread's card in a Cowork project shows when the thread needs approval. It says what Claude wants to do, and the user can answer right there. A few requests are exceptions and open the task first, because only the task's own card shows everything that the user would allow. One example is a request for an artifact that can use the user's connectors without asking. Threads and their cards are available when an organization deploys Claude Desktop with its own model provider and has turned on the project coordinator.